After paying for more deliberation on a product-description classifier, a data scientist finds that its score has barely moved and asks what that tells him. Anthropic's article "Reducing cost and improving performance with Claude Platform" calls this understanding the task shape. It recommends measuring an application's performance across a sweep of effort levels, effort being the setting that tells Claude how hard to work, to see the cost-performance tradeoff for that particular task. On a non-saturated evaluation, a flat performance-cost curve across effort levels suggests the task is not bound by thinking compute, so increasing effort is not beneficial. The reading applies only when the evaluation is non-saturated. This calibration often means running an evaluation across both models and effort levels, a search that `/claude-api hillclimb` performs in Claude Code.